A tester at a retail company, Leila, reports that a half-typed message vanishes when she moves from one support conversation to another in the Android app, and details from the first conversation show up in the second. The developer kept all state in one shared place. The Zoom plugin's Contact Center Android runbook, found in Anthropic's knowledge-work-plugins repository, advises a different design for Zoom Contact Center integrations.

State should be tracked by `engagementId`, the identifier of an engagement, and the app should not assume a single engagement forever. Service and channel state should stay isolated per active engagement. Context-switch events should be handled without losing draft or chat workflow state. For Leila's bug, that means storing each draft under its own `engagementId` and preserving it when the switch event arrives.